**Model upgrades and earlier history edits**

An upgrade, in preserved thinking on the Claude API, moves a conversation to a model that reads the previous model's `thinking` blocks, such as Claude Sonnet 5.5 to Claude Opus 5.5. It keeps the reasoning usable, but it does not wipe out an edit made before the switch. The new model runs the prefix check, which compares the conversation preceding each block with what was recorded when the block was made. If earlier content was changed, that comparison fails on the new model too.